An SEO analyst at an agency is advising a dental clinic on which subjects it could realistically rank for in search. She has hardness scores from two data providers, and she suspects a 40 from one does not mean the same as a 40 from the other.

For this, the Keyword Research Skills plugin from Automations.app, listed in the Claude marketplace, has the `keyword-difficulty` skill. The listing says it evaluates ranking feasibility using both vendor keyword difficulty, the score a data provider assigns, and local SERP evidence, where SERP means search engine results page. Its stated purpose is to compare attainable topics without mixing provider scales, which is the analyst's worry. Because both inputs count, the assessment of a topic for the clinic does not rest on a vendor's score alone.